The deal-tracker skill in Anthropic's investment-banking plugin (anthropics/financial-services) maintains a single running action item list that spans all deals. Its header and allowed values are:

| Action | Deal | Owner | Due Date | Priority | Status |
|---|---|---|---|---|---|
| | | | | P0/P1/P2 | Open/Done/Blocked |

The skill's notes tell Claude to be specific, on the grounds that action items lacking owners and due dates don't get done.